**A widget in our Code sessions can call a delete tool on its server. How do I block that, or at least force a confirmation?**

For an MCP App widget from a server that Claude Code connects itself in a Claude Desktop on 3P Code session (widgets can call tools from version 20.3155.0), add a permission rule for that tool to Claude Code's managed settings. A deny rule blocks the tool, and an ask rule makes Claude Code ask before every call.

If the device, or the WSL distribution, has no managed settings yet, read Anthropic's procedure "Add a key to Claude Code managed settings" before creating any. Skipping it risks new settings that replace the policy Claude Desktop supplies to Claude Code, or that end WSL sessions.